Three measures work together to protect customer data at one AI coding tool company: access verification before a user can view any codebase, Google Cloud's infrastructure, and a certification that Anthropic's case study terms SOC 2 Level 2. The company is Augment Code, a user of Claude on Google Cloud. Its Chief Scientist, Guy Gur-Ari, said that keeping everything inside Google Cloud leaves Augment with a security story that is clean and simple to explain to users.